Python's `AnthropicBedrock` class, imported from `anthropic`, makes a complete call to Claude on Amazon Bedrock when given a bearer token as `api_key` (in place of AWS credentials) and an `aws_region`:

```python
from anthropic import AnthropicBedrock

client = AnthropicBedrock(api_key="your-bearer-token", aws_region="us-west-2")

message = client.messages.create(
    model="us.anthropic.claude-opus-4-6-v1",
    max_tokens=1024,
    messages=[{"role": "user", "content": "Hello!"}],
)
print(message.content)
```

This model, like others numbered 4.6 or lower, doesn't support API version `2026-10-21` on Bedrock. Install the last major SDK version before it with `pip install -U "anthropic[bedrock]<2"`, and keep that version pinned.